`user.tool_confirmation` is the event that a Claude Managed Agents (beta) client sends to decide a tool call that has paused for approval. Its `tool_use_id` field carries the ID of the tool use event being answered, and its `result` field is `"allow"` to approve the call or `"deny"` to reject it. In the TypeScript code below, `call` is the tool use event and `approved` is the user's answer.

```typescript
await client.beta.sessions.events.send(session.id, {
  events: [
    {
      type: "user.tool_confirmation",
      tool_use_id: call.id,
      result: approved ? "allow" : "deny"
    }
  ]
});
```